# Briefing memo for a platform team adopting self-hosted workers

**Subject:** status, data retention and deployment choices for self-hosted Claude Managed Agents

**What gets deployed.** A `self_hosted` environment is served by prebuilt workers, available as the `ant` CLI worker and as SDK helpers. The status is beta on the Claude API and beta on Claude Platform on AWS. The beta header is `managed-agents-2026-04-01`.

**Data retention.** Managed Agents is not eligible for Zero Data Retention (ZDR). The single exception is self-hosted Managed Agents under Legacy ZDR. A session is a stateful resource, and its transcript persists until someone deletes it.

**Process model with the CLI.** There are two commands:

- `ant beta:worker poll` takes work items off the environment's queue. By default it runs each session in process. With `--on-work`, it calls our script for each item.
- `ant beta:worker run` serves one claimed session and exits, which suits it to the entrypoint of a per-session sandbox.

**Dependencies with an SDK worker.** All workers need a Linux or macOS host that has `/bin/bash`. Beyond that, language matters. A TypeScript worker requires Node.js 22 or later and must find `unzip` and `tar` on the `PATH`. Python and Go workers unpack archives using their standard libraries and need no additional binaries. Attaching memory stores adds separate requirements.

**Two settings with different homes.** If the default API endpoint has to be overridden, we set the optional `ANTHROPIC_BASE_URL` on the worker host. If we receive webhooks, we set `ANTHROPIC_WEBHOOK_SIGNING_KEY` on the webhook handler host, where it verifies incoming payloads.